**Checking whether an existing model ID is covered**

An application already calling `claude-haiku-5-5` or `claude-haiku-4-5-20251001` is on a listed model, and so is one calling `claude-sonnet-4-6`, `claude-sonnet-5`, `claude-sonnet-5-5` or `claude-sonnet-5-6`. For the Opus family, the covered IDs are `claude-opus-4-5-20251101`, `claude-opus-4-6`, `claude-opus-4-7`, `claude-opus-4-8`, `claude-opus-5`, `claude-opus-5-5` and `claude-opus-5-6`. What these thirteen share is a place in the supported models of Anthropic's Claude Platform tutorial on thinking across tool calls, where Claude reasons between the lookups of a tool loop.